A legal team that has already set up Anthropic's AI Governance plugin may later want to adjust a single item in its practice profile, the stored record of its playbook positions and settings. Repeating the full cold-start setup interview or hand-editing YAML is unnecessary for that. The plugin, named `ai-governance-legal` in the anthropics/claude-for-legal GitHub repository, has a guided skill for making one change, called `customize` and run as `/ai-governance-legal:customize`.